Antibiotic design and vaccine target prioritisation are the two jobs that Claude can hand to EDEN, the biological foundation model from Basecamp Research. Each job has its own name: designing antibiotics falls to EDEN-AMP, while prioritising vaccine targets falls to EDEN-Immunogenicity. Research is the only permitted use for either one. Claude gains access to this pair of capabilities through a single marketplace connector, EDEN by Basecamp Research.